At a photography studio, Leila wrote a small server that lets Claude work with the image folders on each editor's laptop. The editors are not programmers, and none of them has Node or Python installed. She needs a way to hand them something they can simply install.

Anthropic's `mcp-server-dev` plugin includes a skill for this case, `build-mcpb`. It packages a local stdio MCP server together with its runtime, so that users can install it without Node or Python. The skill is intended for servers that must touch the local machine, which describes Leila's situation, since the folders sit on the laptops. For something that wraps a cloud API, the plugin's default recommendation is different: a remote streamable-HTTP server. Leila can start at the entry skill, `build-mcp-server`, which hands off to `build-mcpb` when it recommends the MCPB path.